**My `~/.claude/settings.json` is writable, I checked. A change I made inside Claude Code still vanishes in the next session. Now what?**

With write access ruled out, two causes are worth checking. The first is that the change was only ever meant for one session. The `--settings` command line flag works that way: it lasts for a single session and writes nothing to any file.

The second is that a level with higher precedence sets the same key. Your user file, `~/.claude/settings.json`, is outranked by the shared project file `.claude/settings.json`, the project local file `.claude/settings.local.json`, a `--settings` flag, and your organization's managed settings. If one of them defines the key, your saved value can be in the file and still lose. Run `/status` to see which settings files Claude Code loaded.